An access token with the `org:admin` scope is one way to authenticate Admin API calls on Claude Platform, such as adding or removing workspace members. The token goes in the `ANTHROPIC_AUTH_TOKEN` environment variable. First unset `ANTHROPIC_API_KEY`: if the two variables both hold values, the Anthropic SDK and the `ant` CLI choose the API key, and that key is what they send.